Marcus, an IT administrator at a logistics firm, has found a prompt that makes Claude produce a response it shouldn't. He has screenshots and a rough paragraph typed up, and his cursor is over the submit button. What he hasn't worked out is whether his finding qualifies or whether his write-up has the right contents.

Anthropic's Model Safety Disclosure Program on HackerOne has a program policy that answers those questions, and Anthropic asks reporters to review it before submitting. The policy covers three things: the program's scope, its reporting guidelines, and what to include in a report. Marcus should read it, compare his draft against it, adjust what needs adjusting and only then submit. The program takes model safety issues in Claude such as jailbreaks, prompt injections and harmful outputs, and it offers no monetary rewards.